**`AgentDefinition` with a `tools` list in the Python Claude Agent SDK**

`AgentDefinition` describes a subagent, a separate agent instance the main agent can spawn, through a `description`, a `prompt`, and a `tools` list that restricts it. The definition goes into the `agents` dictionary of `ClaudeAgentOptions` under a name such as `code-analyzer`, and the options object is passed to `query()`. All three names come from `claude_agent_sdk`. The `allowed_tools` list includes `Agent`, the tool Claude uses to invoke subagents.

```python
from claude_agent_sdk import query, ClaudeAgentOptions, AgentDefinition


async def main():
    async for message in query(
        prompt="Analyze the architecture of this codebase",
        options=ClaudeAgentOptions(
            allowed_tools=["Read", "Grep", "Glob", "Agent"],
            agents={
                "code-analyzer": AgentDefinition(
                    description="Static code analysis and architecture review",
                    prompt="Analyze code structure without making changes.",
                    tools=["Read", "Grep", "Glob"],
                )
            },
        ),
    ):
        if hasattr(message, "result"):
            print(message.result)
```